**Several pooled budgets for one developer**

*A developer on our Claude apps gateway belongs to three groups that each have a shared monthly budget. Once one of those runs out, are they blocked?*

One exhausted pool doesn't cause a refusal while another still has room. A pooled budget is a monthly limit that a whole group spends against. When a developer is in several groups with pooled budgets, the gateway goes through them in order and counts each request against the first budget whose spend is still below its limit. It refuses the request when every one of the budgets is used up. The order comes from `pooled_conflict_rule` in the `admin` block of `gateway.yaml`, which requires v2.1.319 or later and by default tries the largest limit first.